A brewery's recipe scaling assistant currently asks a second model for guidance through a hand-built tool, and the developer would like to drop that plumbing. Claude Managed Agents (beta, header `managed-agents-2026-04-01`) has an advisor: a model that the agent consults for guidance while doing the work itself. It is configured inside the `multiagent` block, next to `workflows` and `subagents`:

```json
{
  "multiagent": {
    "type": "multiagent_20261001",
    "advisor": {"type": "enabled", "model": "claude-opus-5-6"}
  }
}
```

Unlike its two neighbors, `advisor` has no list of agents, so there is nothing to create beforehand. It takes a `model`, which must be present every time an enabled `advisor` is sent, updates included. The setting is disabled by default. In this example `workflows` and `subagents` are omitted, so on a new agent both take their enabled default. Advisor models are not available on Amazon Bedrock.